**What permissions does cma-dispatcher need on SandboxClaims?**

cma-dispatcher is the process that polls a CMA environment's work queue and gives each session its own sandbox pod through Kubernetes Agent Sandbox. On the claim path (`-claim-mode sandbox_claim`), it does that by creating a SandboxClaim, so its namespaced Role needs six verbs on `sandboxclaims` in the `extensions.agents.x-k8s.io` API group: create, get, list, watch, delete and patch.

At startup the dispatcher lists existing claims, and its periodic sweep deletes claims whose session is terminated or missing. It uses patch for the `anthropic.com/last-active` annotation. The claim path exists only on `v1beta1`, and the direct path (`-claim-mode direct`) needs no SandboxClaim access at all.